**Showing a spinner until a server tool finishes**

*My UI starts a spinner on each `server_tool_use` block and stops it when the next block is a result. Some spinners never stop.*

Adjacency is the bug. In the Claude API, a server tool call and its result are linked by ID: the result's `tool_use_id` equals the call's `id`. When Claude calls a server tool and a client tool in one turn, the two blocks land in different responses.

The first response has the call:

```json
{ "type": "server_tool_use", "id": "srvtoolu_01HxbWnMRmbWyMfUtJKC45rA", "name": "web_fetch", "input": { "url": "https://example.com/article" } }
```

A later response, sent after you return your `tool_result` blocks, has the `web_fetch_tool_result` with that same value in `tool_use_id`, and it doesn't repeat the call. Keep the open IDs across responses and stop each spinner when its ID turns up.